**`client.beta.sessions.threads.events.list` (Python SDK, Claude Managed Agents)**

`client.beta.sessions.threads.events.list` lists all past events of a session thread, the thread in which one agent of a Claude Managed Agents (beta) multiagent session works. Pass the thread ID and the `session_id` keyword, then iterate over the result to pull the complete history. Each event exposes fields such as `type` and `processed_at`.

```python
for event in client.beta.sessions.threads.events.list(
    thread.id,
    session_id=session.id,
):
    print(f"[{event.type}] {event.processed_at}")
```